Zingage's home care platform handles protected health information, operates under HIPAA requirements, and takes irreversible actions in production systems, according to Anthropic's case study. Those actions include updating medical records, committing caregivers to shifts, and flagging potential abuse incidents. "We're not integrating a chatbot," CEO Victor Hunt explained. "We're deploying agents that take consequential action in production systems." Zingage builds these agents on Claude.